When a saved HR report already answers a question, Claude can run it; when a question calls for something new, Claude can build an ad hoc query against the company's employee data instead. Both options depend on connecting BambooHR to Claude, and both appear in the BambooHR listing in the Claude marketplace, where the saved reports are the ones stored in BambooHR itself.